**Screenshot or accessibility tree**

Whether a layout looks right, what an image shows and whether the page has rendered are questions for a screenshot. For other observations in the Claude API's browser use tool (`browser_toolset_20260801`), reading the accessibility tree first is the better habit: on a typical page it often uses fewer input tokens, and it delivers element references that are usable at once. Large pages can be cut down to a focused subtree by supplying a container's `ref` or `filter: "interactive"`. The member that performs these tree reads is `read_page`.